A board-game rules assistant sends the same long rulebook to Claude with every question, and prompt caching serves most of that input. The developer estimates spend by multiplying all input tokens by the fresh-input price, then plans eval runs for a long list of candidate configurations.

Cached input on the Claude API is billed below the fresh-input price. Flat accounting ignores that and cache-adjusted accounting includes it, so at a high cache rate like this one the two figures for the same run separate quickly. A nonzero `cache_read_input_tokens` value in responses shows that cache reads are occurring.

Before paying for any runs, the developer should pick one accounting method and work through the rate card on paper for each candidate, using that model's own cache-read price, since it differs by model. This arithmetic can exclude whole configurations with zero eval runs.